The Claude Managed Agents reference custom tool loop for TypeScript (beta sessions API) reads the session history when it starts, and it ends at once if the last turn there is over. Send the `user.message` event first and start the loop afterward. The simple streaming loop for custom tools uses the opposite order, opening its stream with this call before the message is sent:

```typescript
const stream = await client.beta.sessions.events.stream(session.id);
```